Dele maintains a tool that lets Claude check delivery slots for a furniture warehouse. Afraid of leaving any failure unexplained, he has started listing every exception his code could conceivably raise, and the list keeps growing.

That much coverage isn't necessary for an MCP tool. The author only needs to catch the exceptions they expect, such as a lost connection or a timeout, and swap each one for an error message of their own. In version 2 of the MCP Python SDK, that means catching the exception inside the tool's function and raising `ToolError`, imported from `mcp.server.mcpserver.exceptions`, with text that says what went wrong and what Claude should do next.

Dele can handle the dropped connection and the timeout, then stop. The SDK records whatever he leaves uncaught in the MCP server's log, where he can investigate the cause.